Amara, a graduate student in linguistics, has a year of conversations saved in her Claude Pro account, all from a period when she allowed them to be used for improving the model. She now wants to opt out and asks what happens to that older material.

Turning off "Help Improve Claude", found under Settings > Privacy in consumer accounts such as Claude Free, Pro and Max, reaches backward only in part. Anthropic stops using her previously stored chats and coding sessions in future model training runs. Her data is still included in model training that has already started and in models that have already been trained, and the toggle does not remove it from those.

Separately, conversations flagged by Anthropic's safety classifiers may still be used for trust and safety purposes, such as detecting harmful content or enforcing policies.